An owner-built skill in Anthropic's Small Business plugin has no special format of its own. Like the skills that ship with the plugin, it consists of a `SKILL.md` with frontmatter followed by numbered steps, joined by a `reference/` folder when the detail calls for it. Producing skills in this shared shape is what the plugin's `build-agent` skill tells Claude to do when it writes up a task the owner repeats by hand.